An engineering lead named Tomás is sketching a system in which several AI agents read a body of code and then produce written pages about it. He is stuck on how to divide the jobs and what each agent should work with, and he wants an example from a product that shipped.

The Code with Claude session "Designing multi-agent systems: when to split, when to sandbox, what to ship" covers such a case: a product in which Claude generates a fully branded documentation site from a GitHub repo or a URL. The session's description names three elements of its multi-agent architecture. The first is clean context windows. The second is sandboxed agents equipped with unix tools. The third is a division of labor, in which the agents that do the understanding are kept separate from the agents that do the writing.

That third element speaks directly to Tomás's question about dividing jobs.